A company may want Anthropic to tell its customers' Claude API traffic apart without disclosing who those customers are. The two goals are compatible. The feature that separates the traffic is user profiles, and a company can create them and use them for the customers of its product or platform (its end customers) with no need to hand over information that identifies those customers.